A connector with a Google service account key in Claude Tag shares two limits with federated Google Cloud connections if its **Allowed websites** cover Cloud Storage, as `*.googleapis.com` does. For signed URLs, Google checks the identity's access instead of the URL's signature, and Go can fail to download large modules (current behavior, may change). If Claude doesn't need that connector for Cloud Storage, list the Google API hosts that it does need instead.